**Pliant in the Claude marketplace**

Pliant is a corporate card and spend management platform. Its listing in the Claude marketplace offers a connector, a link between Claude and a user's Pliant account, through which that user can query and manage corporate spend, cards, team and accounting data from inside Claude. All of this happens within the Pliant permissions the user already holds.

The listing divides the connector's capabilities into six key feature areas: Spending, Receipts, Transactions, Accounting, Cards, and Members and teams. The first two are about looking things up. Under Spending, a user explores transactions, account activity and trends. Under Receipts, a user finds receipts and obtains the address of their Pliant receipt inbox. The other four areas involve making changes: working on individual transactions, maintaining accounting records, handling cards, and organizing people.

The distinction between reading and changing matters because of the security statement that Pliant's listing makes. According to that statement, Claude accesses only the data that the user's Pliant role permits, so a question about spending trends is answered from what the role allows. The statement also says that changes require the user's approval. Someone who asks Claude to show recent account activity is reading data within their role, while someone who asks Claude to alter a record has to approve that change.